**One score from two graders**

An evaluation of generated code that runs both a model grader for task following and a code grader for syntax ends up with two numbers per test case. A simple way to get a single score is to add them and divide by 2. The Claude Academy course "Claude with Google Cloud's Vertex AI" does that in Python, inside its `run_test_case` function:

```python
model_grade = grade_by_model(test_case, output)
model_score = model_grade["score"]
syntax_score = grade_syntax(output, test_case)

score = (model_score + syntax_score) / 2
```